**How to adjust the timing and recipients of risk detection emails**

Suppose a Berlin team runs self-hosted Claude Managed Agents on Kubernetes and wants risk detection, which reviews sessions for risky acts, to follow local time.

**Change the time zone.** After the first check, which starts when an administrator turns the feature on, checks run daily at 6:00 AM UTC by default, and never more than one at a time. The `console.timezone` setting takes an IANA time zone (default `UTC`) and governs both the daily check and the times printed in emails. Each dot in the key becomes a nesting level, and on Kubernetes the key belongs under `config` in the existing `server` block:

```yaml
server:
  config:
    console:
      timezone: Europe/Berlin
```

If a `console` section already exists, add the key to it. The variable `CMA_CONSOLE__TIMEZONE` is not the route here, because Kubernetes and Docker Compose need the setting in the file. The same holds for `risk_detection.serve` and `risk_detection.retention_age`. Apply the change afterward.

**Know what triggers a message.** Email goes out on two occasions: a daily check finds new high-risk sessions, or risk detection pauses an agent. A **High risk** session is flagged and included in the email after a daily check if email is set up, and it counts toward automatic pause when it was created in the last 24 hours. A **Medium risk** session is flagged without any email.

**Remove one recipient.** An administrator deletes the address from `mail.recipients` and applies the change.

**Stop all email.** Remove the entire `mail` section. Emptying `mail.recipients` doesn't work, since the server doesn't start with an empty list.